**Byos Storage endpoints in the Zoom Video SDK API**

Byos Storage is the Zoom Video SDK API tag for Bring Your Own Storage (BYOS), and it holds six operations in the partner-built Zoom plugin's inventory. One updates the BYOS settings, two list and add storage locations, and three read, change or delete a single location identified by `{storageLocationId}`.

```
PATCH  /videosdk/settings/storage
GET    /videosdk/settings/storage/location
POST   /videosdk/settings/storage/location
GET    /videosdk/settings/storage/location/{storageLocationId}
PATCH  /videosdk/settings/storage/location/{storageLocationId}
DELETE /videosdk/settings/storage/location/{storageLocationId}
```